SKILL.md, the required file of a Claude Code skill, is completed by answering three questions, according to the plugin-dev plugin's skill-development skill. What is the skill's purpose, in a few sentences? When should it be used? How should Claude use it in practice? The answer on when goes in the frontmatter description with specific triggers. Every reusable resource should be referenced so Claude knows how to use it, for example:

```markdown
## Additional Resources

### Reference Files

For detailed patterns and techniques, consult:
- **`references/patterns.md`** - Common patterns
- **`references/advanced.md`** - Advanced use cases

### Example Files

Working examples in `examples/`:
- **`example-script.sh`** - Working example
```